**I'm not a tool builder. Am I right that the Intuition Pumps skill still counts clever use of existing tools as a route to new biology?**

Yes, you are. The Intuition Pumps skill in Anthropic's bio-research plugin has a principle named "Balance Logic and Technology," which says that novel biology can come either from new tools or from clever application of existing tools. In the skill's vocabulary, technology is the building of new capabilities, and logic covers novel uses of them. Its examples include developing base editors on the technology side and applying AlphaFold to identify protein functions on the logic side. The skill does warn separately that applying an existing tool to a new system risks crowding and incrementalism.